**I figured `organization_id` was a free-form optional filter on the plugin versions endpoint, so any admin key could point it at a sister organization or skip it. Right?**

Not quite. On List Plugin Versions in Anthropic's Plugins API (Claude Enterprise organizations only), reading another organization is reserved for a `read:org_audit` or `read:compliance_org_data` key created for all of a parent organization's linked organizations. Every other key may pass only its own organization's ID as `organization_id`, and naming a different organization returns a 404. An Admin API key with just `read:plugins`, for instance, is limited to its own organization. Skipping the parameter isn't always allowed either: a key that has no organization of its own must send `organization_id` on every request.